**`BetaDream`** is the Claude API object that represents a dream. A dream is an asynchronous job with two kinds of reading material: a memory store and past sessions. After reading them, it writes a reorganized version of that memory store. The object belongs to the Dreams API, which is in research preview, so its shape may change without the deprecation period that stable endpoints get. Archive a Dream (`POST /v1/dreams/{dream_id}/archive`) is one endpoint that returns it.